Hoping to get ahead of the holidays, a developer on a recipe app reran the server's Helm upgrade with four months left on the agents' credential. The expiry date did not change, and she wonders whether something will renew it in the background later.

Nothing will. In self-hosted Claude Managed Agents on Kubernetes, the server chart, `cma-server`, stores a new environment key in the Secret each time its `helm upgrade` command runs while the key expires within 60 days. Four months is outside that window. Nothing else renews the key that the charts created, so someone has to run the command again during the last 60 of the key's 365 days, from the top directory of the installed release's archive:

```bash
helm upgrade cma-server kubernetes/server/chart --namespace cma-server -f cma-server-values.yaml --wait
kubectl -n cma rollout restart deployment/cma-dispatcher
```

The restart makes the dispatcher, which polls the server for work, read the new key.